The Claude Academy tutorial "Can you trust what AI tells you?" shows viewers how to set their own level of scrutiny for answers from an AI. This follows from its main idea that trust is a dial you turn, not a switch you flip, so the person asking the question chooses the setting. The video runs 5 minutes and also covers hallucination and sycophancy.